**How do I find which folder a background session is actually writing to?**

Attach to the session and check its working directory; that is its worktree path. Attaching means entering the session's full conversation, which you can do from its row in Claude Code's agent view (`claude agents`, in research preview) or from your shell with the short ID printed when you started it with `claude --bg`:

```bash
claude attach 7c5dcf5d
```

When Claude isolates a background session in a git repository, the worktree sits under `.claude/worktrees/`. A session starts in your working directory and moves only before editing files, so one that hasn't edited anything may not be in a worktree yet.